**Q: I'm new to writing Agent Skills. What's the usual way to tell Claude what shape its output should take?**

Use the template pattern: include a template of the output format in the Skill's instructions. For a report, that might be a Markdown skeleton with a title, an executive summary, key findings and recommendations.

The decision left to you is how strict to be, and the strictness should match what you need. When requirements are strict, as with API responses or data formats, tell Claude to always use the exact structure. When adapting to the case is useful, offer the template as a sensible default and let Claude use its best judgment about the sections.